Marta runs a small translation agency and has started using an AI chat tool for first drafts. One day it summarizes a dense client brief beautifully; the next it ignores a simple request. She wants to understand the pattern and can spare an afternoon for it, but not a semester.

The Claude Academy course "AI capabilities and limitations" fits that window. It takes about 3.5 hours and includes one quiz. Its aim is an accurate mental model of what large language models can and cannot do, and it covers next-token prediction, knowledge, working memory, steerability and context limits. With that model, Marta has a basis for deciding whether to trust the next output and how to fix the last one. The course is at https://academy.claude.com/courses/ai-capabilities-and-limitations.